**Q: I'm about to build our reporting job on Claude's Usage & Cost Admin API. Should I just request a long history and see what happens?**

Start smaller. Test an integration with the Usage & Cost Admin API on small date ranges first, then widen them once it works. The Claude Cookbook's Python connection test asks for a single day:

```python
from datetime import datetime, time, timedelta

end_time = datetime.combine(datetime.utcnow(), time.min)
params = {
    "starting_at": (end_time - timedelta(days=1)).strftime("%Y-%m-%dT%H:%M:%SZ"),
    "ending_at": end_time.strftime("%Y-%m-%dT%H:%M:%SZ"),
    "bucket_width": "1d",
    "limit": 1,
}
```

Those timestamps snap to the start of the day so that they align with bucket boundaries. The second point to settle while planning is data retention: consider what your use case needs, such as how much usage and cost history your reports must cover.